A name used in one version of Zoom's Video SDK or its API may differ in another version. For that reason, a Flutter integration should have its SDK and API names compared with the documentation, or with the raw docs, before it is released. This caution comes from the Video SDK Flutter preflight runbook, a checklist in the Zoom plugin for Claude that is published in the anthropics/knowledge-work-plugins GitHub repository.